A travel agency's developer is writing an internal FAQ about the new link between Claude and the booking system. One draft line claims that no intermediary can ever see what agents look up, or the secrets entered when connecting the booking server.

With an MCP tunnel in Claude Enterprise, that line overstates the protection. The tunnel's TLS session covers only the hop from Anthropic to the agency's proxy. On the earlier hop, between a member's app and Anthropic, tool arguments and results pass through Anthropic's content delivery network (CDN) like any other Claude request or response, and the CDN can read them.

Credentials sent to Anthropic are readable by the CDN as well. Examples are a token for the MCP server and an OAuth client secret. An accurate FAQ entry says that requests are encrypted between Anthropic and the proxy, while tool data and submitted credentials remain visible to the CDN on their way to Anthropic.